The `build-guide` skill in the legal-clinic plugin (anthropics/claude-for-legal) treats three review gates, meaning points where a supervising attorney must check student work, as non-negotiable. Its table marks each one "always supervisor — cannot override". They are client letters that give substantive advice or bad news, draft filings to a court or agency, and status updates to a court. Claude is told to flag these gates as fixed when it interviews the supervisor.